The pedagogy check is a step in the draft skill of the legal-clinic plugin, from Anthropic's claude-for-legal repository. Claude is told to read the supervisor guide for the relevant practice area and look at its `pedagogy_posture` setting. The guide lives at:

```
~/.claude/plugins/config/claude-for-legal/legal-clinic/guides/<practice-area>.md
```

The setting takes one of three values, `guide`, `assist` or `teach`. When no guide exists, or a guide exists without setting a posture, the skill uses `guide`.